**Feature specification: an internal admin console for Claude Managed Agents**

The console lets operators inspect agents (saved configurations) and sessions (runs of an agent) in Claude Managed Agents. The feature is in beta, and the TypeScript SDK adds `anthropic-beta: managed-agents-2026-04-01` to these `client.beta` calls automatically.

**Screen 1, overview.** The left column comes from ListAgents (`GET /v1/agents`, SDK `agents.list`). The right column comes from ListSessions (`GET /v1/sessions`, SDK `sessions.list`) and needs paging controls, since the results are paginated. Selecting an agent loads its versions from ListAgentVersions (`GET /v1/agents/{agent_id}/versions`, SDK `agents.versions.list`).

**Screen 2, agent editor.** Save calls UpdateAgent (`POST /v1/agents/{agent_id}`) and includes the `version` that the operator was editing, always 1 or higher. If the API answers 409, the version no longer matches, and the editor offers to reload. A separate Overwrite button leaves `version` out. The field is optional, and without it the update has no condition and the last write wins, so the button carries a warning.

**Screen 3, session activity.** Events can be read in two ways, and the screen offers both. The History tab polls the paginated ListEvents (`GET /v1/sessions/{session_id}/events`). The Live tab opens a server-sent events stream with StreamEvents (`GET /v1/sessions/{session_id}/events/stream`).

**Screen 4, budget panel.** It appears only for sessions that have a `budget`, and it writes through UpdateSession (`POST /v1/sessions/{session_id}`). Operators type dollars and the console converts them to cents, so $5 is sent as "500". The cap may go up or down, but the form refuses any value that does not exceed the list cost already consumed. Remove sends `null` after a confirmation stating that the budget cannot be put back on this session.